Use the platform's own credentials: that is the rule for managing an organization on Claude Models on Google Cloud (Anthropic managed), and the same rule holds on Claude Platform on AWS. In both cases those credentials take the place of the key that Claude Console and Claude Enterprise organizations use for the APIs that manage and report on an organization, which is called an Admin API key.